To show just the batch limits configured for a Claude organization, a Python script with Admin API credentials needs two nested loops. The outer one walks the entries (further pages load automatically), reading the group type and checking `entry.models` before using it. The inner one reads each limit's type and value. The entries come from the Rate Limits API through the Anthropic SDK's `organization.rate_limits.list(group_type="batch")`.

```python
rate_limits = anthropic.Anthropic().organization.rate_limits.list(group_type="batch")

for entry in rate_limits:
    print(entry.group.type)
    if entry.models:
        print(", ".join(entry.models))
    for limit in entry.limits:
        print(limit.type, limit.value)
```